The `stop_reason` on a `session.thread_status_idle` event explains why a thread in Claude Managed Agents (beta) stopped. When its `type` is `requires_action`, the thread is waiting on your client:

```json
{
  "type": "session.thread_status_idle",
  "id": "sevt_01ABC...",
  "session_thread_id": "sthr_01DEF...",
  "agent_name": "code-reviewer",
  "stop_reason": {
    "type": "requires_action",
    "event_ids": ["sevt_01XYZ..."]
  }
}
```

Here `session_thread_id` and `agent_name` show which subagent is blocked, namely `code-reviewer` in thread `sthr_01DEF...`. The `event_ids` array holds the calls that your client has to answer, a single one in this example.